Back from a shoot, a staff photographer has uploaded her pictures to the company library and faces rows of empty description fields. She would like them filled without typing each one.

If the library runs on Wedia's digital asset management (DAM) platform, one click does it. Wedia integrated Claude into the platform to automatically analyze and describe the images that clients upload. The click sends an image through Claude's vision capabilities and generates metadata, which includes captions, object detection, scene description and other attributes.

Olivier Grenet, Wedia's CTO and co-founder, described the step this way: "An image passes through Claude's Vision model with the click of one small, magnificent button and brings back a lot of information."